**What should my round-by-round results table look like when I'm tuning a Claude app against an eval?**

The `/claude-api hillclimb` loop uses a status table with one row per round, where round 0 is the baseline:

| round | change (one line) | test | train | s/turn | out toks | tool calls | $/run | spend |
|---|---|---|---|---|---|---|---|---|
| 0 | baseline | 0.62 | 0.60 | 19.8 | 480 | 3.1 | $2.60 | 2.60 |
| 1 | when-to-search rule | 0.70 | 0.73 | 19.5 | 492 (1.0×) | 4.2 (1.4×) (up) | $2.97 (1.1×) | 9.70 |

Later rows give output tokens, tool calls and `$/run` with a multiplier relative to baseline, such as the 1.4× on tool calls. Below the table, one line names the best round so far and the next change to try.